**Q: computer use types + matching headers? And is there an older browser type I'm missing?**

Claude's computer use tool, a client tool that your application executes, has three `type` values:

- `computer_toolset_20260801`: stable, no beta header.
- `computer_20251124`: beta, sent with `computer-use-2025-11-24`.
- `computer_20250124`: beta, sent with `computer-use-2025-01-24`.

The first is the successor to the two beta versions. Those earlier versions are available on the models listed for them, so confirm model support before relying on one.

You aren't missing a browser type. `browser_toolset_20260801` is the browser use tool's first version, and it takes no beta header. It and `computer_toolset_20260801` are both client toolsets, where a single `tools` entry declares a fixed set of member tools.